**Why filtering Claude Tag events for `enabled` or `reply_mode` finds nothing**

A script that searches the Activity Feed for Claude Tag setting names misses most changes, because the feed renames them. A change to `enabled` is listed as `slackbot_version`, new `instructions` as `system_prompt_addendum`, a different `model` as `default_model`, and a new `environment_id` as `default_environment_id`. Changing `reply_mode` always yields the pair `self_sleep` and `wake_level`. Only `guest_policy` keeps its name. Look for these values in the `updated_fields` list of `ccr_agent_updated`, the event for a setting change on a Slack channel or workspace. Recording needs the Compliance API turned on; the beta Claude Tag API is limited to Claude Enterprise.